Public bodies, government agencies among them, identify themselves with a government web page that names them when they apply to Anthropic from the link of a vendor whose product they use Claude in. The finance figure, majority owner and registration details can be skipped. A separate legal entity, or a government-owned or controlled lab, enterprise or fund, still submits registration details. Should the Verification Portal ask an agency for a business check, the agency contacts its Anthropic account team or support before beginning it.